Event-driven backend follow-up for a Zoom Virtual Agent project is handed to the webhooks skill of the partner-built Zoom plugin for Claude. API workflows for knowledge-base automation go to rest-api, OAuth app setup and tokens go to oauth, and Contact Center app/web/mobile patterns go to contact-center. These four links form the chaining list of one skill in that plugin, which sits in Anthropic's GitHub repository anthropics/knowledge-work-plugins and is named `build-zoom-virtual-agent`.